`command-center.md` in the Claude for Manufacturing plugin describes the ordinary form of a command-center page: a page offered in the conversation, together with its placement line. That form still applies to every command-center page except two. The exceptions are the live dashboards, Operations Command Center and Quality Register, which are published to the Claude artifact store and updated in place on later runs.